"It asked me the same thing six times," a warehouse manager complains about the stock-reorder assistant. Lucas traces the bug: his Model Context Protocol (MCP) client checks a background job every few seconds and opens a new prompt each time it sees the unanswered question.

The job is a task under the MCP Tasks Extension (SEP-2663, created 2026-04-27, Final). While its status is `input_required`, `tasks/get` responses list all outstanding server-to-client requests in `inputRequests`, so the same entry can show up in consecutive polls. Clients SHOULD deduplicate `inputRequests` keys across those polls to avoid presenting a request to the user or model more than once. They SHOULD also track the keys to avoid responding to a request more than once through `tasks/update`.

Lucas records, per task, which keys were shown and which were answered. SEP-2663 is a historical record, and the current MCP specification is authoritative.